Deep into a long refactoring conversation, a mobile developer wants to branch off and try a second approach in the background. He wonders whether the new branch can reuse the cached conversation or has to start cold.

The command for branching in Claude Code is `/fork`, which starts a new background session from the current conversation. Claude Code 2.1.257 improved `/fork` so that the new background session keeps the original conversation's prompt cache, the stored prompt content that can be reused on later requests. The improvement comes from how the fork receives its worktree briefing, the note about the worktree it is working in. That briefing now arrives as a message instead of as a change to the system prompt, which lets the fork keep the cache.